A grain cooperative's developer joined every permission name from a vendor's catalog into one string of about 5,000 bytes and sent it along with a signing key. The response was a bare `400` with no error code.

The developer was adding an `oauth2_jwt_bearer` credential to a Bundle through the Claude Tag API, which is in beta and available only to Claude Enterprise organizations. With this type, Claude Tag signs a JSON Web Token (JWT) and trades it for an access token. Five text fields hold at most 4,096 bytes each: `token_endpoint`, `issuer`, `audience`, `subject` and `scope`.

The fix is to cut `scope` to the permissions that the cooperative needs. Claude Tag sends `scope` only inside the JWT, so if the vendor doesn't read it there, the access token can carry more or less access than was requested.